**I assumed the notes field in the asset-comps progress file gets overwritten with a fresh summary at each phase. Is that how it works?**

No, it only grows. In the asset-comps skill from Anthropic's anthropics/life-sciences repository, `iteration_notes` is a field of `progress.json`, the skill's loop-control file, and it serves as a running log of what each phase did and the choices made. The skill's instruction to Claude reads: "Add to `iteration_notes` at each write. Never drop or replace what's there." Since `progress.json` is written after every phase or revision, each of those writes appends to the existing notes. The completed version of the file follows the same rule, with the field holding the notes so far plus those of the final phase.